Before moving a Go application to Anthropic SDK v2 (Claude API version `2026-10-21`), check its environment for settings that v1 was passing over. If `ANTHROPIC_API_KEY`, another environment credential or a profile on disk supplied a credential, v1 did not read the variables for custom headers and for the webhook signing key. Every client from `anthropic.NewClient` applies them in v2, wherever its credential comes from. Their names are `ANTHROPIC_CUSTOM_HEADERS` and `ANTHROPIC_WEBHOOK_SIGNING_KEY`.